Two employees at a diagnostic lab message their administrator on the same morning. An office coordinator wants to hand Claude Desktop a task involving patient results, and an engineer wants Claude's help with code that loads those results. The lab's Claude Enterprise organization has HIPAA enabled, but its Primary Owner hasn't yet applied the HIPAA configuration to Claude Code (local mode) and Cowork (local mode).

In this state, Cowork is available but not covered under the Business Associate Agreement (BAA), so the coordinator must keep protected health information (PHI) out of it.

The engineer's answer depends on zero data retention (ZDR). Claude Code is covered only with ZDR enabled, and ZDR is available on qualified accounts only. Without ZDR, Claude Code is also available but not covered. PHI must not be used with any product that isn't covered.